**Which per-minute allowance a plugin operation spends**

Rolling a plugin back, uploading a version, removing a group's installation setting, deleting a plugin, creating one, or updating a marketplace all draw on one allowance of 60 per minute in the Plugins API for Claude Enterprise. Listing and downloading through `GET` draw on a separate 300 per minute. Checking a marketplace counts as a read and is also held to 10 per minute across both validation endpoints, with both checks made before the body is read. These per-organization figures are the Plugins API rate limits.